`BetaToolRunner` is the Java SDK type for the Claude API's beta tool runner, which sends requests, executes the tools Claude calls and keeps conversation state. It is returned by `client.beta().messages().toolRunner(...)`, which accepts a `ToolRunnerCreateParams`. That builder holds the first request in `initialMessageParams` and the loop bound in `maxIterations`. An enhanced `for` loop yields each `BetaMessage`. Here `getWeather` is a tool defined elsewhere.

```java
BetaToolRunner runner = client.beta()
    .messages()
    .toolRunner(ToolRunnerCreateParams.builder()
        .initialMessageParams(MessageCreateParams.builder()
            .model(Model.CLAUDE_OPUS_5_6)
            .maxTokens(1024)
            .addUserMessage("Give me a detailed weather report for every major US city.")
            .addTool(getWeather)
            .build())
        .maxIterations(10L)
        .build());

for (BetaMessage message : runner) {
    // Inspect each response.
}
```